Copying production settings into a prompt cache warm-up works for adaptive-thinking traffic on the Claude API, but one kind of traffic cannot be mirrored. When real requests use extended thinking, the warm-up call, sent with `max_tokens: 0`, fails with an `invalid_request_error` if it includes the same thinking configuration. The rejected setting is `thinking.type: "enabled"`, available only on Claude Mythos Preview and on Claude 4.6 and earlier models. Any pre-warm for such traffic has to go out without it.